# Mid-Meeting Reconnection in the Zoom Plugin's Meeting SDK Bot

A meeting bot that has joined successfully can still lose its connection. The Meeting SDK Bot (Linux) guide in the partner-built Zoom plugin (anthropics/knowledge-work-plugins) handles this in an example C++ class named `MeetingBot`.

## Watching the status

The callback `onMeetingStatusChanged` receives each change of meeting status. `MEETING_STATUS_RECONNECTING` produces only a log line saying that the SDK is reconnecting. Both `MEETING_STATUS_FAILED` and `MEETING_STATUS_DISCONNECTING` lead to `handleDisconnection`. When `MEETING_STATUS_INMEETING` arrives and `reconnectionAttempt` is above zero, the bot logs success and sets the counter back to 0.

## Deciding whether to retry

`handleDisconnection` first adds one to the counter. If the counter has reached `config.reconnect_max_attempts`, the bot stops trying: it runs `cleanup()` and calls `notifyFailure("Max reconnection attempts exceeded")`.

## Waiting

Below the limit, the bot applies exponential backoff, meaning that the wait doubles with each attempt. The wait happens on a detached thread:

```cpp
// Exponential backoff: 2s, 4s, 8s...
int delay_ms = config.reconnect_base_delay_ms 
               * (1 << (reconnectionAttempt - 1));

std::thread([this, delay_ms]() {
    std::this_thread::sleep_for(std::chrono::milliseconds(delay_ms));
    attemptRejoin();
}).detach();
```

## Rejoining

`attemptRejoin()` passes four cached values to `joinMeetingWithRetry`: the meeting number, the password, the OBF token and the bot name. The OBF token lets the bot join "on behalf of" a user. An expired token should be replaced with a fresh one from the REST API before the join, but the sample marks that call as a TODO and does not implement it. An unsuccessful rejoin ends with `cleanup()` and `notifyFailure("Reconnection failed")`.